**Total beginner question: what kinds of credentials can I put in a vault so my agent can sign in to an MCP server? One of my servers uses OAuth.**

For Model Context Protocol (MCP) servers, Claude Managed Agents (beta) has two vault credential types: `static_bearer` and `mcp_oauth`. The OAuth one, `mcp_oauth`, fits your OAuth server. A vault is a collection of credentials that you register once, then attach to a session by passing its ID in `vault_ids`. Whichever type you choose, the credential is paired with a server through its `mcp_server_url`, which has to refer to the same server as the `url` in the agent's `mcp_servers`. A failed OAuth token refresh shows up in the session as `mcp_authentication_failed_error`.